**Decision guide: recording what a customer inquiry contains**

The customer-inquiry-intake skill in Anthropic's Claude for Manufacturing plugin gives Claude specific instructions for quantities and drawings. Each case below pairs a situation with the treatment the skill prescribes.

**The customer lists several volumes to be priced.** These are quantity breaks. Each one is captured as a separate entry and carries its unit of measure.

**The customer gives a span, such as "500 to 2,000 depending on the program".** The endpoints are captured, along with a note that this is a range and not a set of breaks. The skill keeps the distinction because the two forms ask for different quotes.

**The drawing is an image with no dimensional text.** Whatever is visible gets extracted, and the line is marked for human review. The governing rule is that a drawing is read and never inferred from.

**A feature has no tolerance callout, and the drawing prints a general tolerance.** A note such as "Unspecified tolerances ±0.005 in" is part of the drawing, so applying it to that feature is reading and not inference. The entry is recorded as `reading_basis: general_note`, and the note is cited beside the feature.

**A feature has no callout, and the drawing states no tolerance at all.** No value is taken from the feature type or from what is typical. The allowance for general notes covers only a tolerance that is stated on the drawing.

**A field has two conflicting values, or none.** A field with conflicting values goes to the ambiguous register and an unstated field goes to the missing register, which are two separate lists.